An engineer on a fantasy-football advice app isn't seeing any reuse of the app's long scoring rules, so she keeps adding "save this part" markers throughout the request. Nothing improves. The prompt opens with this request's live scores, and the fixed rules follow them.

Her markers are `cache_control` breakpoints, and in Claude API prompt caching they matter less than ordering. The cache is a prefix match, so a change early in the prompt invalidates every breakpoint after it. With the order wrong, no number of markers helps. With the order right, most caching works for free.

She should restructure the prompt before touching markers again. The request renders as `tools`, then `system`, then `messages`, so the unchanging scoring rules go early, a breakpoint goes where they end, and the live scores go after that breakpoint.